**My Slack thread is on a Sonnet model, so why would our admin disabling Claude Opus 5 stop Claude from using my personal connectors?**

The thread's model isn't the only one involved. When a Claude Tag task uses your personal connectors, the ones you set up in your own Claude account, it passes through checks that run on Claude Opus 5. That holds whichever model your thread runs on. For as long as Claude Opus 5 is off, Claude declines those tasks.

On the Enterprise plan, ask your admin to keep Claude Opus 5 turned on under **Model access** on the **Models** page, even if no channel or workspace has it as its **Model** setting.